**Q: My schema lists `name`, then `price`, then `sku`. Can I load Claude's JSON straight into a three-column row in that order?**

No. With Claude API structured outputs (a JSON schema passed in `output_config.format`), the order of values can vary, so map each column by key: `name` to the name column, `sku` to the SKU column. Positional reading can put a price where a name belongs.

Two steps come before that lookup. First check `stop_reason`, because a response that stopped for `max_tokens` may be incomplete and one that stopped for `refusal` may not match the schema. When it is `end_turn`, take the JSON from the last `text` block in `content`. The first block is the wrong place to look.